`Invoice` is a five-field Pydantic model for extracting invoice data with structured outputs, the Claude Platform feature that makes a response follow a JSON schema. Three fields are strings, one is a float, and one is a list of `LineItem` records. The `date` field is among the strings.

```python
from pydantic import BaseModel

class LineItem(BaseModel):
    description: str
    quantity: float
    unit_price: float

class Invoice(BaseModel):
    invoice_number: str
    date: str
    total_amount: float
    line_items: list[LineItem]
    customer_name: str
```

With the Anthropic Python SDK, the class is passed to `client.messages.parse()` as `output_format=Invoice`.